**Estimating upgrade work for several clients**

A freelance developer maintains chatbots for a gym chain, a florist and a museum, each on a different Claude model, and must quote the cost of moving them to Claude Fable 5.2. Two Messages API rules govern every request to that model. Adaptive thinking is always on, so `thinking` types `enabled` (with `budget_tokens`) and `disabled` return 400 errors. Forced tool use isn't supported, so `tool_choice` types `any` and `tool` do too.

| Current model | Breaking rules |
| --- | --- |
| Claude Fable 5.1, Claude Mythos 5.1, Claude Opus 5.6, Claude Opus 5.5 | Neither |
| Claude Fable 5, Claude Mythos 5 | Forced tool use only |
| Claude Opus 5 or an earlier Claude Opus model | Both |

The gym's bot on Claude Opus 5.5 needs nothing for these two rules. The florist's on Claude Fable 5 needs a `tool_choice` review, and the museum's on Claude Opus 5 needs both fields checked.